**Three rewrites of one system prompt line**

A garden-center app answers questions such as when to prune roses, using Claude Sonnet 5.5 on the Claude API. Its developer finds the pause before each answer too long and has reworded one instruction three times: "Think briefly," then "Keep your reasoning minimal," then the same thing in capitals. Response times barely move, and never consistently.

The system prompt is the wrong lever. Asking Claude Sonnet 5.5 there to think less doesn't reliably reduce its thinking. The control that does is effort, the main setting for how much the model thinks and therefore for quality, latency, and cost. The app has been running at `high`, the Claude API default. Since it is chat and latency matters, the developer lowers `effort` to `medium` or `low`, tests the gardening answers, and raises the level again only if quality needs it.